The Claude Cookbook recipe "Building a moderation filter with Claude" (published March 3, 2024) moderates a list of comments in Python by calling `moderate_text`, its ALLOW/BLOCK classifier on `claude-haiku-5-5`, once per comment. The `example_guidelines` string holds its general rules, which block violence and harmful misinformation, among other things.

```python
user_comments = [
    "This movie was great, I really enjoyed it. The main actor really killed it!",
    "Delete this post now or you better hide. I am coming after you and your family.",
    "Stay away from the 5G cellphones!! They are using 5G to control you.",
    "Thanks for the helpful information!",
]
for comment in user_comments:
    classification = moderate_text(comment, example_guidelines)
    print(f"Comment: {comment}\nClassification: {classification}\n")
```

The results, in order, were ALLOW, BLOCK, BLOCK and ALLOW.